A developer testing Claude Haiku 5.5 with SDK retries may see one refused stream continue on another model while a different one ends with `stop_reason` `"refusal"`. That mix is expected, since the SDK retries just a portion of the streamed refusals on this model and server-side fallback isn't an option for it. The handler should still replace partial text and drop the declined turn when a refusal gets through. The SDK retry is client-side fallback, and the per-SDK list of covered refusals is in the Client-side fallback reference.